When an artifact is absent from the list of artifacts in a Claude data export, two exclusions can explain it. The list skips artifacts that were deleted, and it skips those made in a chat before September 16, 2026, which are called legacy artifacts. For the second group, the text can usually be found in the artifact's chat.